An engineer at a tutoring marketplace is walking a customer through the permissions Anthropic gets on the customer's own Amazon S3 bucket, and the customer wants to know whether every grant was actually in use. For Enterprise Frontier Safeguards (EFS) on Claude Platform, the Terraform setup file marks the ones that were not. The verify role, which serves "Test setup" and later checks, has five grants in its `anthropic-verify` policy for calls that Anthropic did not make when the file was written:

- `ReadInventoryManifests`: `s3:GetObject` on `manifest.json` and `manifest.checksum` under `inventory/` and `safeguards-data/inventory/`
- `ListInventoryReports`: `s3:ListBucket` on those two prefixes
- `ReadBucketTags`: `s3:GetBucketTagging`
- `ReadIntelligentTieringConfiguration`: `s3:GetIntelligentTieringConfiguration`
- `DescribeBucketKey`: `kms:DescribeKey` on the bucket's KMS key

Each is granted ahead of time so that a later use needs no update, which is the reason the engineer can pass on.